**Q: Where do an old beta MCP tunnel's credentials live, and when should I wipe them?**

Delete them last, after the old Claude Enterprise tunnel (the one marked "This is a beta tunnel") has been archived. The location depends on how it was deployed:

- **Helm:** the old install's Secret. By default it's named `mcp-tunnel` and sits in the `mcp-tunnel` namespace.
- **Docker Compose:** the old install's `data/` directory. Delete it by its full path.

Go through this for every install of the old tunnel, not just one. Before running a deletion command, read it over and make sure that `mcp-tunnel-3` appears nowhere in it, since that name belongs to the new install that replaced the old tunnel.